# How to plan and review a new tag with PaidSync's Google Tag Manager Skills plugin

These steps show one way to combine three skills from Google Tag Manager Skills by PaidSync.ai, a plugin in the Claude marketplace. Skill descriptions follow PaidSync's listing.

1. **Choose where to work from.** The plugin can use an export of your Google Tag Manager container, or it can work live through the bundled PaidSync connector, which connects to `mcp.paidsync.ai`.

2. **Plan the tag with `gtm-tag-build`.** This skill plans a new tag end to end. The plan includes the event the site must push, the trigger that the tag fires on, the data layer variables, the tag itself with its settings and consent requirement, and a test in preview mode.

3. **Look at consent with `gtm-consent-mode-check`.** Because the plan gives the tag a consent requirement, the container's Consent Mode v2 setup is a related thing to examine. The skill checks that consent defaults are set on Consent Initialization before any tag, and it covers all four consent types, which include `ad_storage`, `analytics_storage` and `ad_user_data`.

4. **Review before going live with `gtm-publish-review`.** This skill compares a workspace or version against the live version and covers what it adds, removes or changes, the risk of each item, and a preview test. It also plans the way back, known as a rollback.

5. **Expect an approval request.** PaidSync's listing says that the skills ask for your approval before any change.